A maintainer of a typed client library is modeling the tool calls that the Claude Messages API can return, and she asks how web browser actions, computer actions and ordinary tool calls fit into one type. `ToolsetToolUseBlock` is the union that holds them. It has three members:

```
ToolsetToolUseBlock = BrowserToolUseBlock or ComputerToolUseBlock or ToolUseBlock
```

`ToolUseBlock` is the generic object. The other two are unions in their own right. `BrowserToolUseBlock` has 31 variants, among them `BrowserNavigateToolUseBlock`, `BrowserListTabsToolUseBlock` and `BrowserNewTabToolUseBlock`. For her library this means a two-level structure: a top-level type with three branches, and under the browser branch a second type with 31 cases. She plans the browser work around that count, then moves on to the variants of `ComputerToolUseBlock`.